**A dependable pointer to the affected thinking block**

Code that has to locate a failing thinking block in its own `messages` array needs an index it can rely on. The Claude API's "bound to a different conversation" 400 error is a weak basis, because it counts a `role: "system"` message, or a second same-role message in a row, as part of the previous message, so its position can be too low. With the `thinking-binding-controls-2026-08-01` beta header, the exact location as sent comes from the `path` field of each `input_transformations` entry:

```json
{"type": "thinking_dropped", "path": "messages.1.content.0", "reason": "prefix_binding_mismatch"}
```